A 60% cost reduction and a 47% time reduction on the median DRACO research task, for 4.1 points of average score: Anthropic recorded this result for one Claude Opus 5.5 agent running at `medium` effort. The cause was a pair of changes, stating that time matters and showing the elapsed time on every request. Other benchmarks gained less. Typical time savings were 14% on HLE and 7% on an internal physics set, and physics scores came in 3.0 points lower.